Spending caps at a language-learning company trip earlier than its invoices justify, because the company pays its inference provider a different rate than list price. Its conversation agents run with session budgets on a self-hosted Claude Managed Agents server.

The server computes a session's cost for budgets from its own pricing settings. `pricing.models` maps a model ID to its `input` and `output` prices in US dollars per million tokens. The default is Anthropic's list prices as of the server's release, and models left out of the map keep their defaults, so only the differently priced model needs an entry. The setting is file only, and each price goes in quotes:

```yaml
pricing:
  models:
    <model-id>:
      input: "2.5"
      output: "12"
```

The units differ between the two sides: these prices are in dollars, while a budget's amount is in cents (`"500"` is $5).